A wedding photographer requested a copy of her Claude chats on Friday afternoon, then left for a weekend shoot. On Monday she opens the email, clicks the link, and gets no file.

The download link for a Claude data export expires 24 hours after it is created, so hers lapsed on Saturday. Her account is still open, which makes the fix simple: she returns to Settings > Privacy on the Claude web app or Claude Desktop, clicks "Export data" again, and receives a new link by email.

This time she should download the file as soon as the message arrives, because a link may work only once even within the 24 hours. Repeating the export is not possible in one case: when the link was emailed because a personal account closed.